Two sisters and their three employees run a catering business, and money for software is tight. They would like to try a shared workspace where AI agents work alongside them, but they worry that a free tier would give them only a couple of the tools and lock away the rest.

The Ambiguous listing in the Claude marketplace addresses this directly. Ambiguous is a workspace for human-AI collaboration with 17 productivity apps, among them Docs, Mail, Chat, Sheets, CRM and Calendar. According to the listing, teams of up to five can use all 17 apps for free. The catering team has exactly five people, so it falls within that limit. The free offer as listed covers teams of that size or smaller, which the sisters should keep in mind if they hire a sixth person.